Importing existing External Storage into Terraform does not activate it. Activation, the step in which Anthropic checks the bucket that an organization keeps in its own cloud account, does take place when the storage is created. This difference between import and create is documented for `anthropic_beta_external_storage` in the Anthropic Terraform provider.